`extraKnownMarketplaces` entries that share a marketplace name across several Claude Code settings files are not merged. Claude Code takes the entry from the highest-precedence file whole, and that entry inherits none of the lower-precedence entry's fields. As a result, a redefinition can't pair one file's `source.headers` credential with a URL that another file controls. Before v2.1.228, Claude Code merged same-name entries field by field, which let an entry in a higher-precedence file pick up fields it didn't set, including another file's `headers`.